**Which email do I enter for a Linked billing tester, and how picky is the match?**

Enter the address of the person's Claude account. The **Test users** list, which controls who can link an organization to a Linked billing app (beta) before it's live, compares your entry with the account's address exactly, ignoring only letter case.

For an account registered as `name@example.com`:

| Entry on the list | Matches? |
| --- | --- |
| `name@example.com` | Yes |
| `Name@Example.com` | Yes, case doesn't matter |
| `name+test@example.com` | No, it's a different address |

The reverse holds as well: if the account itself uses `name+test@example.com`, listing `name@example.com` won't identify that person, and the approval page refuses anyone who isn't on the list.